Three skills are called for when a Zoom design creates a meeting, handles real-time updates and refreshes OAuth tokens safely: `zoom-rest-api`, `zoom-oauth` and `zoom-webhooks`. The same trio serves distributed meeting creation and event processing with retries, queues and reconciliation, a scenario named High-Volume Meeting Platform. Code that merely schedules, updates or deletes meetings, called Meeting Automation, takes `zoom-rest-api` alone. These mappings come from `zoom-general`, the cross-product reference skill of the partner-built Zoom plugin in the anthropics/knowledge-work-plugins repository.